**Q: We keep sending the same spreadsheet and the same PDF to Claude in request after request, which feels silly. Is there a way to send them once? And how do we get back files the agent makes?**

The Files API on the Claude Platform handles both. It is storage for the documents an agent reads and writes. You upload a PDF or spreadsheet once, and in later requests you reference it by its ID instead of re-sending it.

It works in the other direction too: when the agent creates files, you download them through the Files API. Anthropic has made the Files API generally available on the Claude Platform, alongside computer use and the Skills API.